**Less waiting on a turn in Claude Code 2.1.232**

Reporting a problem in the middle of a response stopped requiring a wait in Claude Code 2.1.232, when `/feedback` and `/bug` began opening at once instead of after the turn ends. Reviews at the high, xhigh and max effort levels also moved into a background agent, as reviews at the remaining levels had been running. The command behind those reviews is `/code-review`.